**Where the Continue with Claude dialog box doesn't appear**

The **Continue with Claude** dialog box, part of sign-up from your connector in the Sign in with Claude beta, depends on where the person connects. Claude for iOS and Claude for Android don't display it. It also doesn't appear when the person adds a plugin, meaning a bundle of connectors and tools, that includes your connector along with others. In the plugin case, the dialog box can still appear later, during the plugin's setup.